Adding or removing co-editors of a Zoom event and listing them use classic OAuth scope names that differ in more than the read or write ending. For listing, the noun is plural: `zoom_events_coeditors:read` and `zoom_events_coeditors:read:admin`. For adding or removing, it is singular: `zoom_events_coeditor:write` and `zoom_events_coeditor:write:admin`. The Zoom plugin in Anthropic's `anthropics/knowledge-work-plugins` repository shows both spellings in its Zoom Events scope listing.